Desktop Commander is a plugin that appears in the Claude plugin marketplace on claude.com. It takes the form of an MCP server, where MCP stands for Model Context Protocol. The listing names three areas that the server handles: terminal commands, process management, and file operations. The Desktop Commander page also offers a way to install the plugin and a "View source" link to the plugin's source.